MCP (Model Context Protocol) connects Claude to external services and data sources. Skills serve a different role: they provide procedural knowledge, meaning instructions for how to complete specific tasks or workflows. The two can be used together, with MCP connections giving Claude access to tools and skills teaching Claude how to use those tools effectively.